The CFO of a nonprofit on Claude's Enterprise plan hopes that automatic model selection will shrink the bill. His staff have mostly stuck to the less intelligent models so far.

He shouldn't budget for savings. The model router in unified Claude, a beta feature that appears as Auto in the model picker, is roughly cost neutral overall, but the result varies by organization. In Anthropic's testing, total spend across organizations came out about even. Organizations that defaulted to or tended to select less intelligent models, as his does, tended to pay slightly more. Cost rises when Auto picks a larger model than members would normally use and falls when it picks a smaller one. After turning Auto on, he can watch spend per member on the "Auto model" page in Analytics, if his organization has it.